**Troubleshooting: A Reply from Claude on Vertex AI Ends Sooner Than Expected**

**Symptom.** The text shown in the chat interface stops early, sometimes partway through a thought.

**Where to look.** Inspect the response that Google Cloud's Vertex AI returned to your server. Besides the message (the generated text), it contains a stop reason, which states why the model stopped generating, and usage, which counts the input and output tokens. Tokens are the small chunks of text that Claude reads and produces.

**Possible causes.** After each token it generates, Claude checks three conditions to decide whether to continue.

1. *Max tokens reached.* Max tokens is one of the fields that every request must include, alongside Google Cloud credentials, the model name and the messages list. It caps how many tokens the model can generate. Compare the output token count in usage with the value your server sent. If the limit ended the reply, send a higher value.
2. *Stop sequence.* Claude encountered a predefined stop phrase. Check whether that phrase can turn up in an ordinary answer before the point where you want the reply to end.
3. *Natural ending.* Claude generated an end-of-sequence token, its signal that it has reached a natural conclusion. In this case nothing cut the reply off.

**A check that does not work.** Searching the message text for the end-of-sequence token finds nothing, because that token is a special signal and not visible text. The stop reason is the place to learn how generation ended.